**Staying within purchased seats when adding people**

An admin who wants to add staff to a Claude Team or Enterprise organization without exceeding the seats already bought should avoid relying on an invite link or organization discovery, since people who join those ways can add paid seats automatically once the purchased ones are used. The route that stays inside the count draws on existing seats, one per pending invitation. That route is inviting by email, under Organization settings > Members.